**Q: Mike Krieger's weekend port: how big, and what checks?**

Mike Krieger, co-lead of Anthropic Labs, migrated a Python codebase to 165,000 lines of TypeScript over a weekend, as described in Anthropic's July 16, 2026 article on running code migrations with Claude Code. The project involved hundreds of agents. Its checks included eight phase gates and three adversarial review rounds. It ended with a final parity check that diffed the output of every command against the Python original, comparing what the TypeScript version produced with what the Python version produced.